**How a client learns what a prompt accepts (MCP)**

To show a vacation planning template and collect its inputs, an AI application needs to know what the template is called, what it does and which inputs it takes. A Model Context Protocol (MCP) server provides these as `name`, `title`, `description` and `arguments`. Inside `arguments`, entries pair a `name` with a `description`, and `required` can be present or left out, as `interests` shows here:

```json
{"name": "plan-vacation", "title": "Plan a vacation", "description": "Guide through vacation planning process", "arguments": [{"name": "destination", "description": "City to visit", "required": true}, {"name": "interests", "description": "Comma-separated list of interests"}]}
```

This object is a prompt definition, returned by `prompts/list`.